At an online shop, a thread about trouble with the payment provider went quiet yesterday. Orders are going through, so the store's engineering manager asks why Claude hasn't flagged the thread as abandoned.

The `ONCALL.md` policy in Anthropic's On-Call Kit tells Claude not to call an incident `stale`, its term for an open incident that looks abandoned, if its checks can't see the incident's actual symptom. A healthy proxy covers only the path it measures. In the template's own example, "checkouts are flowing" proves the checkout path, not the whole payment provider. If the reported symptom lay elsewhere, healthy checkouts don't show it has gone.

When Claude does post a "looks stale" nudge, the policy requires it to carry its one-line evidence, such as "thread quiet 26h; merges flowing; no related alerts".